A freelance developer named Omar is setting up an HTTP client to pull QoS summaries from Zoom. He has paths such as `/videosdk/sessions/{sessionId}/users/qos_summary` but doesn't know which address goes in front of them or where the machine-readable definition lives.

The QSS reference in the partner-built Zoom plugin for Claude (`skills/rest-api/references/qss.md` in anthropics/knowledge-work-plugins) gives both. According to that file, the Zoom QSS API's base URL is `https://api.zoom.us/v2`, so a full request joins the base and the path:

```
GET https://api.zoom.us/v2/videosdk/sessions/{sessionId}/users/qos_summary
```

The canonical OpenAPI JSON, the specification that the reference mirrors, is at https://developers.zoom.us/api-hub/qss/methods/endpoints.json. Omar can compare his client against that document. For authentication details, the QSS reference points to `authentication.md` in the same folder.